Rachel likes tidy scripts. The launcher she wrote for her team's runners wipes the environment and sets only a few variables before it starts Claude Code.

That cleanup is a risk once the runners sit behind the self-hosted Agent Proxy, a public beta of Claude Code. A self-hosted runner hands environment variables to whatever starts `claude` for it. Any wrapper script or lifecycle hook that starts `claude` must pass those variables through. If it drops them, the runner's sessions can connect directly and bypass the proxy, and no error appears to warn her.

Rachel rewrites the launcher so that `claude` receives the environment variables the runner gave the script. She then reviews each lifecycle hook that starts `claude` for the same mistake.